The `agent_with_overrides` form lets one Claude Managed Agents session replace settings that normally belong to its agent. An agent object, created in Python with `client.beta.agents.create`, is where `model`, `system` (the system prompt) and `tools` are set. Supplying this form as the `agent` value in `client.beta.sessions.create` changes them for the session being created and for no other. An existing agent is still required, so `agents.create()` remains the first step.